**Q: I figured all Managed Agents calls on Claude Platform on AWS would show up in CloudTrail as the same kind of event. Is that so?**

They are split between CloudTrail's two event types, Management and Data, according to the resource.

Management events cover vaults and webhooks: everything under `/v1/vaults`, including the `/v1/vaults/{id}/credentials` routes, and everything under `/v1/webhooks`. Data events cover sessions, environments and memory stores, meaning the routes under `/v1/sessions`, `/v1/environments` and `/v1/memory_stores`.

Whether a call reads or writes makes no difference for these resources. `GET /v1/vaults` is a Management event, for example, while `DELETE /v1/memory_stores/{id}` is a Data event.